**Q: Writing my own Dockerfile for Claude apps gateway on ECS Fargate. How do the config and credentials get into the container?**

They arrive by separate routes in the AWS example, which is a working example rather than a supported production deployment. The config is baked in at build time: your filled-in `gateway.yaml` has to land at `/etc/claude/gateway.yaml` inside the image. The Dockerfile in Anthropic's example bundle already copies it there, and a custom Dockerfile for ECS must copy it to the same path.

Credentials stay out of the image. The ECS task definition references three AWS Secrets Manager secrets by ARN and injects them as the environment variables `GATEWAY_JWT_SECRET`, `OIDC_CLIENT_SECRET` and `GATEWAY_POSTGRES_URL`. The config picks them up at boot through references such as `${GATEWAY_JWT_SECRET}`.